"Don't let infrastructure slow down your agent build" is a Claude Platform article written by Alexander Bricken and dated December 14, 2026. It belongs to Anthropic's Notes from the Field series, where Anthropic's forward deployed engineers and technical deployment leads share best practices drawn from real customer deployments. The article's thesis is that an enterprise agent project is rarely delayed because the agent is too hard to build. More often, it says, such projects are blocked on data, access and infrastructure.